Someone prototyping a puzzle hunt companion wants a small Python script that changes a conversation midway and prints which reasoning gets discarded. The Claude API's prefix check invalidates a thinking block when content before it changes, and the Python SDK's beta Messages method can show this on `claude-opus-5-6`:

```python
import anthropic

client = anthropic.Anthropic()
user_turns = [
    "How many positive integers below 500 have exactly 6 positive divisors?",
    "How many have exactly 8?",
    "How many have exactly 10?",
]
messages = []
for turn, user_turn in enumerate(user_turns, start=1):
    messages.append({"role": "user", "content": user_turn})
    response = client.beta.messages.create(
        model="claude-opus-5-6",
        max_tokens=16000,
        thinking={
            "type": "adaptive",
            "block_binding": {"prefix_mismatch_behavior": "drop_block"},
        },
        system="Answer briefly." if turn == len(user_turns) else anthropic.omit,
        messages=messages,
        betas=["thinking-binding-controls-2026-08-01"],
    )
    messages.append({"role": "assistant", "content": response.content})
    for entry in response.input_transformations or []:
        if entry.type == "thinking_dropped":
            print(entry.type, entry.path, entry.reason)
```

`anthropic.omit` leaves `system` out until the last turn, where the new prompt changes the prefix deliberately. Appending `response.content` keeps the thinking blocks in the history. Claude Opus 5.6 can skip thinking on a turn, so fewer entries may print.